**Why some Claude access needs its own step in a migration plan**

An admin on a Claude Enterprise plan who is scheduling a move to Claude Desktop on a cloud provider should start by asking whether the organization depends on a restricted model or an access program. If so, that dependency deserves a separate step and some lead time. The reason is the way such access is granted. It happens in two stages: the organization receives it first, and it is then enabled platform by platform. The mechanism behind that first stage is a verification program, such as the Cyber Verification Program (CVP).